**/sandbox and /test-accounts in the PayPal plugin for Claude**

`/sandbox` and `/test-accounts` are two slash commands in the PayPal plugin for Claude, and both display information about the PayPal sandbox. `/sandbox` shows PayPal sandbox setup, credentials and developer dashboard resources. `/test-accounts` shows PayPal sandbox test accounts and scenario-specific testing tips.

```
/sandbox
/test-accounts
```